**Our convention puts vendor-related IAM roles under a path and names them after the vendor, like `/vendors/anthropic-efs-reader`. Will that work for reading our EFS bucket?**

It won't. Two deny statements in the bucket policy of a Claude Platform Enterprise Frontier Safeguards (EFS) S3 bucket block `s3:*` for roles named `anthropic-efs-*`. `NoAnthropicRoleUnderAPath` catches any such role under a path, which covers your example. `OnlyThisStacksAnthropicRoles` refuses the others unless they live in the bucket's own AWS account and match `anthropic-efs-<role_digest>-*`, where the digest is the 20 characters specific to that bucket's setup.

For any role of your own that needs the bucket, the Terraform runner included, leave `anthropic-efs-` out of both the name and the path.